**Why the mockups work but look like anyone's product**

An IT administrator at a furniture retailer let a few staff try Claude Design. The prototypes worked, but the fonts, colors, and buttons looked nothing like the company's website, and people started correcting them one by one.

The missing piece is a design system. In Claude Design, an organization's design system keeps projects true to its brand, typography, color palette, and component patterns. Without one, Claude Design produces functional but generic output that doesn't reflect the brand.

The most important step before rolling out Claude Design on a Team or Enterprise plan is having an experienced designer set up that design system. Once it is in place, every project the team creates automatically reflects the brand. The administrator should therefore follow this order: design system setup first, broader access second.